**Can I pick the model for one Claude Code run without editing my config? I already have `ANTHROPIC_MODEL` exported.**

Yes. Launch Claude Code with the `--model` flag, which sets the model for the current session. It overrides both the `ANTHROPIC_MODEL` environment variable and the `model` setting, so you can leave your export and your settings as they are.

The value can be a model alias, such as `sonnet`, `opus`, `haiku`, or `fable`, or a model's full name:

```bash
claude --model opus
claude --model claude-sonnet-5
```

The first command uses an alias, and the second spells out the full name.